Date, time, name and dosage regimen must all be recorded when a rescue medication is given, and its use should, where possible, wait a specified timeframe after the study intervention. Protocol writers also need to state whether the site supplies the medication, whether the sponsor provides it or it is obtained locally, and which named rescue medications are allowed. Model wording covering these points, with blanks to customize, appears as the example text of Section 6.5.1 Rescue Medicine in the NIH/FDA template used by the clinical-trial-protocol skill in Anthropic's anthropics/healthcare repository.